After years of acquisitions, a podcast network deploys its transcript-search assistant's connectivity in four ways: a Helm release with hand-made credentials, a Helm release fed by an automated vault sync, a single container host, and an Argo CD application. One engineer has to refresh the credential everywhere and wants to know which procedure goes with which.

For a Claude Enterprise MCP tunnel, replacing the connect token has three variants:

- **Helm, with a Secret you create yourself:** store the token in a new Secret and point `tunnel.connectTokenSecret` at it.
- **Helm, with a secrets tool:** keep the Secret, have the tool write the token, and change `tunnel.tokenVersion` to restart the pods.
- **Docker Compose:** store the token in `data/connect-token` and briefly run a second tunnel client.

Argo CD and `kubectl apply` installs, Kustomize included, follow the Helm instructions wherever their tool has none of its own.